**Quick one for our changelog audit: three Claude API beta headers from spring 2026 appear in our repo. Which feature does each unlock?**

Each belongs to a separate launch:

- `output-300k-2026-03-24` came with the March 30, 2026 change that raised the `max_tokens` cap to 300k on the Message Batches API, for Claude Opus 4.6 and Claude Sonnet 4.6.
- `managed-agents-2026-04-01` was required on all endpoints of Claude Managed Agents, the fully managed agent harness that launched in beta on April 8, 2026.
- `advisor-tool-2026-03-01` was the header for the advisor tool, which launched in beta on April 9, 2026 and paired a faster executor model with a higher-intelligence advisor model.

The date inside each header string differs from the feature's launch date, so copy the strings exactly.